**Prompt recipes in Claude Code**

Prompt recipes are prompt patterns for everyday Claude Code tasks: exploring unfamiliar code, debugging, refactoring, writing tests and creating pull requests (PRs). Every recipe works in any Claude Code surface, so no recipe is tied to one way of running the tool. The wording is a starting point that you adapt to your project. A recipe that names `utils.js` or `user.ts`, for example, should be rewritten with the files you are working on.